The Claude in Academy toggle controls whether a Team or Enterprise organization's users can use Claude in Claude Academy, and Owners and Primary Owners can change it at any time. They find Claude in Academy and click the toggle. Clicking "Keep disabled" before December 10, 2026, the date it turns on by default for organizations that haven't chosen, keeps it off. Clicking "Enable now" turns it on sooner. The Compliance API records changes to this setting. With a HIPAA-ready configuration, the toggle is locked.